**Grep and ignore files in Claude Code 2.1.334**

Grep, the search tool in Claude Code, was changed in version 2.1.334 (December 1, 2026) to apply fewer ignore files in some sessions. As a result, Grep can show files that those ignore files previously hid from its results. The change was described as affecting some sessions, not every session.